Claude Opus 4.8's browser use tool carries the identifier `browser_toolset_20260801` on Claude Platform, and its purpose is tasks inside webpages. The model supports it in addition to computer use, the capability for operating a computer, which is available through `computer_toolset_20260801` and `computer_20251124`. A developer on Claude Opus 4.8 therefore has one tool aimed at webpages and separate identifiers for computer use.